# Choosing a Host for a Remote MCP Server: A Decision Guide

The `build-mcp-server` skill in Anthropic's `mcp-server-dev` plugin ships minimal remote streamable-HTTP MCP servers in two frameworks: the TypeScript SDK (`@modelcontextprotocol/sdk`) with Express, and FastMCP 3.x for Python. Its scaffold reference describes three ways to put such a server online.

**If speed matters most, use Cloudflare Workers.** The reference calls this the fastest path, taking two commands to go from zero to a live `https://` URL on the free tier. One condition comes with it: the Workers path uses its own Workers-native scaffold, not Express. The steps are in the skill's `deploy-cloudflare-workers.md` file.

**If the server is already built on the Express scaffold, use any Node host.** Render, Railway, Fly.io and a VPS are the examples given. The container recipe is short: start from the `node:20-slim` image, copy the code in, run `npm ci`, and start the server with `node dist/server.js`.

**If the server is written in FastMCP, follow the same approach with a Python base image** in place of the Node one.

| Starting point | Where it runs | What to use |
|---|---|---|
| Nothing yet, quickest live URL wanted | Cloudflare Workers | Workers-native scaffold |
| Express scaffold | Render, Railway, Fly.io, a VPS | `node:20-slim` container |
| FastMCP server | Same story as the Express scaffold | Python base image |

Every option ends with a URL. After deployment, users connect by adding that URL directly, and no install step is required of them.